Members of a Working Group in the Model Context Protocol (MCP) community have a rough idea for a new optional capability. It is too early for formal acceptance, and so far they have been trading prototype code in personal repositories.

Experimental extensions were designed for this stage. SEP-2133, created on 2025-01-21, defines two kinds of MCP extension within the project. Official extensions are maintained by MCP maintainers. Experimental extensions are an incubation pathway for Working Groups and Interest Groups to prototype and collaborate on extension ideas before formal acceptance. They are maintained within the MCP organization but are not yet officially accepted.

The group can develop its idea as an experimental extension, associated with the Working Group and clearly marked as experimental so that nobody mistakes it for an official one. SEP-2133 is a historical record, so the current MCP specification is authoritative.